Bug reports in an open-source project arrive with log files of wildly different lengths, and a triage bot forwards them to Claude Opus 5.6. The maintainer cuts every log at a fixed line number, which discards useful detail from some and gives no real measure of any.

Token counting on the Claude API measures a request before it is sent. That number helps keep prompts within the model's context window and helps the bot stay within its usage tier's rate limits. In Python:

```python
import anthropic

client = anthropic.Anthropic()

with open("/path/to/crash.log") as log_file:
    log_text = log_file.read()

response = client.messages.count_tokens(
    model="claude-opus-5-6",
    system="You triage bug reports",
    messages=[{"role": "user", "content": log_text}],
)
print(response.json())
```

With `input_tokens` in hand, the bot trims only logs that are too large and paces heavy requests. The count is an estimate that can differ by a small amount, so leaving a margin is sensible. Counting is free and has its own rate limit, independent of message creation.